Maren runs a two-person advisory practice. She spends her evenings researching holdings, assembling meeting notes and writing up what clients said, and she wants more of those hours for the clients themselves. Anthropic released Claude for Financial Advisors for this problem. It is a suite of connectors and workflow skills designed to help with the research, prep and documentation tasks that occupy a financial advisor's time and keep the advisor from client-facing work. The connectors link Claude to the custodians, portfolio platforms, CRMs and planning tools that advisors depend on. The skills are tailored to the daily work of a financial advisor. For Maren, the target is the work around her meetings: the research beforehand, the preparation and the documentation afterward.